**Classic project usage in our Claude Enterprise Analytics API dashboard is sliding month after month. Are people giving up on projects?**

They may be moving to the new projects experience. Its usage is not counted in classic project figures, so those figures can drop as users adopt it. Check `/v1/organizations/analytics/projects` alongside the classic endpoint, `/v1/organizations/analytics/apps/chat/projects`, before drawing a conclusion.

Upgrades add a counting hazard. Upgrading a classic project archives it and creates a project in the new experience with its own `chan_` ID. The chats stay in the archived classic project. The upgraded project can then appear on both endpoints under two IDs, and no field links them, so a total of projects across both endpoints can count it twice.